Prompt caching works with the Message Batches API, but without a guarantee of cache hits. Batch requests are asynchronous and can be processed concurrently and in any order, so hits are provided on a best-effort basis. Placing an identical `cache_control` block, the marker for cached prompt content, in every request of the batch raises the likelihood of a hit. A system block marked this way looks as follows in Python:

```python
{
    "type": "text",
    "text": "<the entire contents of Pride and Prejudice>",
    "cache_control": {"type": "ephemeral"},
}
```